Last quarter, Marcus pasted chart screenshots into the board deck for his retail chain. When the CFO asked for a small change, he had to rebuild the chart from scratch. He also spent time hunting for the previous deck and the brand template in the team's shared folder.

Two Claude Cowork connectors, which link Cowork directly to his systems, address these problems when he builds variance slides. The Microsoft 365 connector reads the variance workbook and writes a real .pptx with editable charts and his master layout. The Google Drive connector pulls last quarter's deck and the brand template from the shared FP&A folder.

Marcus sets up both under Customize → Connectors in Cowork, and he controls their permissions and access. The charts in the resulting deck can be edited when the CFO asks for a change.